**We want each Zoom Contact Center campaign to decide at runtime which channel opens. If a service from an earlier channel conflicts, I assume I have to release it before opening the next one?**

That's correct. The campaign-mode channel router scenario in the Zoom plugin, a partner-built plugin in Anthropic's knowledge-work-plugins repository, selects chat, video, ZVA or scheduled callback at runtime, per campaign. The flow starts by fetching campaigns by API key and inspecting the campaign channels. It then builds a channel-specific item with campaign mode. Its last step is the one you describe: release the previous conflicting service before opening the new channel.